**I dumped a channel's settings through the Claude Tag API as a backup. Is that everything I need before deleting it?**

No. The API doesn't show all of a channel's configuration, and removal deletes the hidden parts too, such as the channel's list of plugins. Open the channel in claude.ai and check it there first.

Transcripts need their own step. Removal deletes the channel's sessions and their transcripts, so export any that you must keep before sending the request. Expect them to name the channel by its agent ID.

Both steps matter because a removal can't be undone: the channel's configuration, sessions, memory, routines, and artifacts are deleted. The Claude Tag API is in beta and available to Claude Enterprise organizations only.